Large colored rectangles full of data text on a finished pitch slide show that the placeholder format was copied instead of replaced. The mistake is to overwrite the guidance in a yellow, orange or similarly colored instruction box with actual data and leave the box in place, although that box only signals what content belongs there. Output should be formatted differently, typically as dark text on a white or light background or as properly styled shapes. The pitch-deck skill in Anthropic's financial-services GitHub repository labels this Anti-Pattern 1.